A roofer who wants work from property managers has no sales database hooked up. He asks where the names would even come from, and whether he'd be getting a second-rate result.

When the data provider Apollo isn't connected, the lead-finder skill in Anthropic's Small Business plugin has Claude build the prospect list from public sources and tell the owner what to expect. The skill's model reply is:

```
"Apollo isn't connected, so I'll build this from public sources — permit
filings, the property association roster, and review sites. Expect a shorter
list than a data provider would give, but every row will be one I actually
checked."
```

The roofer's list would be shorter, with each entry checked. The skill holds that web-sourced lists are often better per row, and it tells Claude to say that plainly rather than apologize for the path taken.